Text planted in a webpage or an image can carry instructions aimed at an AI model that is viewing the screen. This is prompt injection, and along with jailbreaks it is a vulnerability when Claude controls a desktop. Keep a human overseeing any task that demands perfect precision or involves sensitive user information, and check Claude's actions and logs carefully in every case. These precautions apply to the computer use tool.